**Q: Finance wants a dashboard of our Claude costs. What should I know before wiring one up?**

Build it on the Usage and Cost Analytics API of Claude Platform. It offers usage endpoints and cost endpoints, with dimensions and filters for breaking down and narrowing the data. Several conditions shape the design:

- Requests use a beta header.
- Date ranges and time buckets have limits, which affects how you structure long reporting periods.
- Credentials are documented per organization type and platform, so use the ones listed for your setup.
- If you already read the legacy reports, a migration table maps them to this API.

The header, the limits and data freshness are covered at `https://platform.claude.com/docs/en/manage-claude/usage-cost-analytics-api.md`.